Oskar designs the interface for a tutoring app. He plans one panel for what the agent says and another for its thinking, and he asks the backend developer how many kinds of incremental update the code has to tell apart.

There are two. In the beta Managed Agents Sessions API on the Claude platform, `BetaManagedAgentsDeltaType` takes one of two string values:

```
"agent.message"
"agent.thinking"
```

Both values begin with `agent.` and differ only in the suffix, so the developer compares the whole string. Oskar's layout lines up with that split: `"agent.message"` corresponds to his panel for messages, and `"agent.thinking"` corresponds to his panel for thinking. No third value appears in the definition of `BetaManagedAgentsDeltaType`.